**Q: I switched off the Claude Docs connector because I figured I only needed it for documents. Can I still ask Claude Code for a shared spreadsheet from the Sheets template?**

Not until you turn the connector back on. Despite its name, the Claude Docs connector serves two artifact templates in Claude Code: Docs and Sheets. Claude uses it to write the content of both, so each template requires it. If you disabled it, re-enable it first and then ask for the spreadsheet. When it's connected, the `/mcp` command lists it as `claude.ai Claude Docs`. On Team and Enterprise plans, the Sheets template must also be turned on for your organization.